**Accurate coordinates and maximum magnification from one function**

A tool that magnifies image regions for Claude has two sizing needs. The uploaded picture must match what Claude sees, or requested coordinates will not line up, and each crop should be enlarged until it fills the image budget, so that small elements cover more 28×28-pixel patches. The Claude Cookbook zoom tool meets both with `resized_size()`, from Anthropic's vision coordinates guide. For enlargement, its Python code inflates the crop's size far past the limits and lets the function search back down:

```python
def zoom_size(width: int, height: int) -> tuple[int, int]:
    return resized_size(width * 10_000, height * 10_000)
```